**Does Claude connect to research tools like Benchling or PubMed?**

*I've just joined a biotech lab and I'm curious whether Claude can hook into the scientific tools we use, or whether its integrations stop at general office software.*

They go further than office software. Claude for Life Sciences is the industry solution for your field, and it offers connectors, which are integrations that link Claude to external tools and data sources. Six are named for life sciences: BioRender, PubMed, Benchling, Synapse.org, 10x Genomics and Scholar Gateway. Both of the tools you asked about, Benchling and PubMed, are on that list. Claude for Life Sciences also includes getting-started material, which is a sensible first stop for someone new to the lab.